**How far does a compliance grant extend?**

It extends to all of an organization's workspaces. On Claude Models on Google Cloud (Anthropic managed), whoever holds the compliance IAM permissions is authorized for every workspace in the organization, and the only predefined role that supplies them is Claude Admin (`roles/claude.admin`). The set has five members: `complianceReviewItems.get`, `complianceReviewNotices.list`, `complianceReviewCases.list`, `complianceReviewCases.get` and `complianceReviewCases.update`. Together they are what authorizes calls to the Safety Cases API, whose routes begin with `/v1/compliance/review`.